**`claude_code_metrics.core_metrics` in List User Activity**

`claude_code_metrics.core_metrics` holds the core Claude Code figures in a row from List User Activity (`GET /v1/organizations/analytics/users`), the beta Claude API endpoint available on a Claude Enterprise plan with a `read:analytics` key. It contains:

- `artifacts_created_count`: artifacts created in Claude Code sessions
- `commit_count`: commits made via Claude Code
- `distinct_session_count`: distinct Claude Code sessions
- `lines_of_code`: an object with `added_count` and `removed_count`
- `pull_request_count`: pull requests created via Claude Code